# Checklist: finding a command you expected in Claude Code

Work through these checks when a command isn't where you looked for it.

- **Confirm that the menu opened.** With vim editor mode on and the prompt in NORMAL mode, `/` brings up reverse history search, just as `Ctrl+R` does. From that empty search prompt, the sequence `Esc`, `i`, `/` reaches the command menu.

- **Filter the list.** A `/` alone shows what is available to you, and adding letters narrows the results. The list combines built-in commands, skills (bundled and user-authored), and commands that plugins and MCP servers contribute.

- **Try a plugin skill's short name.** A plugin skill carries its plugin's name as a prefix, as in `myplugin:deploy-app`. Completion also matches the bare part after the colon, so `/deploy` is enough to find that skill. Inserting the match produces the full `/myplugin:deploy-app`.

- **Type the whole name.** A few commands are left out of the `/` menu on purpose even though they are available. Entering the full name runs them. Put it at the start of the message, because that is the only position from which Claude Code runs a command itself.

- **Consider your platform and plan.** Some built-in commands depend on one or the other, so not every user sees all of them. A built-in command that shows up in a colleague's menu may be missing from yours for that reason.